Drone hobbyists use a Go flight-planning helper in which Claude checks wind readings through a function and explains the result live. The code ranges over the output at two levels but tests for failure only in the outer one, discarding the inner error with an underscore.

In the beta streaming tool runner of the Claude API Go SDK, `runner.AllStreaming(ctx)` is iterated with `range` and yields `events, err` pairs. Every `events` value is ranged over in turn and yields `event, err` pairs. Since each level delivers its own error, a check belongs in both loops.

```go
for events, err := range runner.AllStreaming(ctx) {
    if err != nil { log.Fatal(err) }
    for event, err := range events {
        if err != nil { log.Fatal(err) }
        fmt.Print(event.Delta.Text)
    }
}
```

The `runner` is created by `client.Beta.Messages.NewToolRunnerStreaming`, and it builds each message and runs that message's tool calls.